**Proxy support in Claude Desktop on Claude for Government**

Claude Desktop in Claude for Government follows the operating system's proxy settings, including PAC URLs. Coverage is not total, because some traffic bypasses the proxy. Where no proxy settings reach the Cowork sandbox (the virtual machine that runs Cowork's shell commands), as happens on Linux, those commands connect directly. TLS inspection at the agency's proxy should work, and the agency should validate it in its own environment before rollout.